Claude Code artifacts were in beta for Team and Enterprise organizations when Anthropic announced them on June 18, 2026. An artifact is a live, interactive web page built from a Claude Code session's full context. The feature was available from two places, the Claude Code CLI (command-line interface) and the desktop app, while the pages themselves open in any browser.